**When a WSL session is the right choice**

The WSL session in Claude Code Desktop, a Code tab session that executes inside a WSL 2 distribution on Windows, is meant for repositories stored in that distribution's filesystem. Reaching such files from the Windows side means going through a network filesystem. That route has two costs: it is slow, and it breaks file watching. A WSL session avoids both because Claude Code runs in the distribution where the files live.